An agent asked to translate a set of text files needs those files in place by the time the request is sent. One setup in self-hosted Claude Managed Agents handles this with plain directory access: you put the texts in the agent's working directory, send the message, and later read the translations from that directory. This procedure applies when the sandbox runs on a worker that you start yourself.